Last time an automated tuning session touched a Claude-powered school-lunch menu bot, its developer hovered over the terminal all afternoon, unsure which files might be edited next. She would like to start the next session and walk away.

The eval hill-climbing workflow for Claude apps (`/claude-api hillclimb`) requires a clear yes on a plan before any file is changed, and it produces that plan without being asked. The plan has three pieces. A scope table with the columns "will change" and "won't touch" shows at a glance which files and knobs are in play. A choice of who applies changes sets whether results are reviewed afterward, the default, or each diff is approved before it runs. A short approach paragraph describes how the loop will be run.

Having approved those three pieces, she can trust the loop to run without checking in every twenty minutes.